**`--protocol-era` in the MCP Inspector CLI**

`--protocol-era` selects the protocol era that the Model Context Protocol (MCP) Inspector CLI uses when it talks to a server. With `modern`, listing the tools checks that the server answers 2026-07-28 clients. The default is `legacy`, which exercises only the 2025-era handshake. Running the command once per value tests both eras, and for the TypeScript weather server each run lists `get_alerts` and `get_forecast`.

```bash
npx @modelcontextprotocol/inspector --cli node build/index.js --protocol-era modern --method tools/list
npx @modelcontextprotocol/inspector --cli node build/index.js --protocol-era legacy --method tools/list
```